The aia-generation skill in Anthropic's claude-for-legal AI governance plugin (ai-governance-legal) ends an AI impact assessment for a non-lawyer user with a confirm-list. Its heading reads "Things I'm not certain about — ask your attorney to confirm before relying on this:". Every uncertain assertion is gathered there, and each item gives three things: what Claude said, what it is uncertain about, and why the point matters to the assessment.